Last year's internal notes list prices and limits for the Claude API, and the team behind a veterinary appointment-reminder writer is about to plan its speed work around them. Some entries differ from what the documentation currently shows.

Availability, parameters, headers, limits and prices are all facts that can change. The claude-api skill's `/claude-api latency-optimize` workflow therefore takes them from a documentation page fetched in the current session, never from memory or from the workflow's own guide. If a fetched page and that guide disagree, the fetched page wins. The team can apply the same standard to its notes: for each speed-up under consideration, it fetches the relevant page during the session and uses the values found there.